**Putting a spreadsheet on disk for an agent to read**

Sometimes a Managed Agents session needs an input as an actual file in its sandbox, such as a sales spreadsheet that was stored with the Files API. Mounting covers this case: the upload appears below `/mnt/session/uploads`, and the agent can read it but cannot write to it. Files attached this way are called session resources. If the input should instead arrive as part of a message, for example a screenshot, its `file_id` goes in an `image` or `document` block of a `user.message` event.